**Q: My Claude Managed Agents run gave a plausible answer, but I'd like proof that it opened our skill's instructions. How can I check after the fact?**

Look at the session's recorded events. In the Anthropic Python SDK, `client.beta.sessions.events.list` returns them. Keep only the `agent.tool_use` events whose `name` is `read`, the built-in file reading tool, and collect the `file_path` from each input. If the skill's `SKILL.md` appears in the resulting list, the agent opened it. The call is part of the `managed-agents-2026-04-01` beta:

```python
BETAS = ["managed-agents-2026-04-01"]

reads = [
    ev.input.get("file_path")
    for ev in client.beta.sessions.events.list(session.id, limit=1000, betas=BETAS)
    if ev.type == "agent.tool_use" and ev.name == "read"
]
for path in reads:
    print(path)
```